`storeconnect-forms`, part of the StoreConnect Agent Skills plugin in the Claude marketplace, covers forms on a StoreConnect storefront. It treats the Liquid form tag and the registered form names with their usable fields. The forms it lists include login, register, account, add-to-cart and cart, the four checkout steps, vouchers and promo codes.